**Q: Some of our people sign in to apps with their Claude Console account and never pick a workspace. Whose retention setting applies to them?**

The default workspace's. When an app allows sign-in with a Claude Console account and no workspace is chosen, those requests fall back to the default workspace and follow its setting.

This matters if your organization has Legacy ZDR (legacy zero data retention) and you're enabling 30-day retention somewhere, for example to use a Covered Model, meaning a model that requires 30-day retention unless you qualify for zero retention. Enable it on the default workspace and these fallback requests are retained too. Enable it on a different workspace and you avoid retaining them, since other workspaces keep Legacy ZDR.